**Invisible characters and blank owners in a plugin marketplace**

A newline, an escape character or a Unicode bidirectional-formatting character can sit inside a name without being obvious on screen. Claude Code does not allow them in the name of a plugin marketplace, nor in the name of any plugin entry that the marketplace lists. An owner whose name is empty is also invalid. All three mistakes show up as Errors when `marketplace.json` is checked with `claude plugin validate`. For the owner, the wording says "author": the message is `Author name cannot be empty`, and the field to fix is `owner.name`.